**Is every plugin version scanned, in every organization?**

*I'm writing onboarding notes for our Claude Enterprise admins and was about to say "all plugins get a content scan." Accurate?*

That overstates it in several ways. Content scanning is an organization setting in claude.ai, so it only applies once it has been turned on. While it is on, it covers newly stored versions, and claude.ai exempts some of those. It is also not offered to organizations that use customer-managed encryption keys or zero data retention.

The Plugins API reports each result in the version's `content_scan` field. A version that was not scanned, such as one stored before the setting was enabled, has `content_scan: null`.